On the consent screen, a user decides which parts of their work record Claude may read, choosing among six categories of data called scopes. The options are named Work Activity, Career Signals, Patterns, Plans & Goals, Impact Updates and Team. This is how access is granted in the Find Your Great connector, listed on the Claude marketplace.